The founder of a wine-club app built its Claude setup with Terraform under an organization she created as a side project. Now the company has its own organization, and she points the same configuration at it by changing `organization_id` and the credentials.

With the Anthropic Terraform provider, switching organizations can go two ways. The provider can stop with the error `Resource belongs to another organization`, which halts the run and makes the problem obvious. The plan can also show a resource being created again. Applying that plan produces the resource anew and leaves the original outside Terraform, so the configuration no longer manages it.

Because the error isn't guaranteed, she reads the plan line by line before applying. Each entry that would create something she already built marks an original that Terraform would stop tracking, and she decides what to do with it first.